To get a Claude API access token saved on your own computer for a particular workspace, sign in through the browser with the `ant` CLI. The first time, you are asked for a workspace, and members of several organizations pick the organization before that. The token that the CLI keeps is for the chosen workspace. This command starts the flow:

```bash
ant auth login
```